"One page out of forty came back as a server error, so I made the script skip it," writes a developer at a restaurant group. Her script pulls the company's Claude Enterprise cloud sessions into a cost report, and skipping a page loses every session on it.

One cause of a 503 on the Compliance API's remote session endpoints is tags, the labels such as cost codes that users in eligible organizations set on their sessions. When the API can't read the tags of a single session, the whole request fails with a 503 error.

The right handling is to send the request again with backoff, waiting longer between attempts. Both `GET /v1/compliance/apps/sessions/remote` and `GET /v1/compliance/apps/sessions/remote/{session_id}/messages` return `tags`, so her retry logic should cover list calls and transcript calls alike. The endpoints are for Claude Enterprise only and require the `read:compliance_user_data` scope.